`max_tokens: 0`, when used for a Claude prompt cache keep-alive (an idle-time repeat request that refreshes an entry), is bound by the same rejected combinations as cache pre-warming. For Claude Fable 5.2, Claude Fable 5.1, Claude Mythos 5.2 and Claude Mythos 5.1, three of them can come up in practice:

- `stream: true`
- structured outputs (`output_config.format`)
- Message Batches

Forced `tool_choice` and `thinking.type: "enabled"` conflict with it too, but those models already answer both with a 400 error, so a previously successful request won't contain them.